An index-out-of-range error keeps hitting a car owner's manual assistant whenever the cited page is a short one. The code loops from the first block number through the last block number inclusive, then reads a block that does not exist.

The assistant sends manual pages to the Messages API as `search_result` blocks with citations enabled, and gets back `search_result_location` citations. Their block range is half-open. `start_block_index` is the 0-based position of the first cited text block in the result's `content` array. `end_block_index` is exclusive: it sits one past the last cited block and is always greater than `start_block_index`.

A page containing just one text block is therefore cited like this:

```json
{
  "type": "search_result_location",
  "cited_text": "Check tire pressure when the tires are cold.",
  "source": "kb://manual-tires",
  "title": "Tire Care",
  "search_result_index": 0,
  "start_block_index": 0,
  "end_block_index": 1
}
```

The loop should stop before `end_block_index`. A range of 1 to 3 covers blocks 1 and 2.